After running comparisons for two different rules, a junior associate notices that the options at the bottom of each result are worded differently. She asks her supervising partner whether one of them came out wrong.

A difference is expected. Both results came from the policy-diff skill in the regulatory-legal plugin of Anthropic's claude-for-legal repository, which compares a regulatory change against a policy library and closes with a next-steps decision tree, a set of options for the lawyer. The tree has five default branches:

- draft the X
- escalate
- get more facts
- watch and wait
- something else

The skill calls these five "a starting point, not a lock-in" and tells Claude to customize the options to what the diff just produced. Two diffs with different findings can therefore end in differently worded trees, and the associate need not expect the default list word for word.